# Changing a member's role in a workspace with the Claude API

In the Claude API, a workspace member is a user who holds a role in a particular Workspace. The Update Workspace Member endpoint changes that role. It is a POST request to this path:

```
POST /v1/organizations/workspaces/{workspace_id}/members/{user_id}
```

The two placeholders in the path identify whose role changes and where. Both are strings. `workspace_id` is the ID of the Workspace, and `user_id` is the ID of the User.

The request body carries the change itself in a single parameter, `workspace_role`. Its type is `WorkspaceRole`, and its value is the new role that the user should have in the workspace. Five values are accepted:

- `"workspace_admin"`
- `"workspace_billing"`
- `"workspace_developer"`
- `"workspace_restricted_developer"`
- `"workspace_user"`

Every one of these names begins with the prefix `workspace_`, so a bare word such as `admin` or `developer` is not among the accepted values.

The endpoint returns a `WorkspaceMember` object. After a request that sets the role to `"workspace_admin"`, a response with status 200 looks like this:

```json
{
  "type": "workspace_member",
  "user_id": "user_01WxYzAbCdEfGhJkMnPqRsTu",
  "workspace_id": "wrkspc_01AbCdEfGhJkLmNpQrStUvWx",
  "workspace_role": "workspace_admin"
}
```

This example response names the user, the workspace and the role together, and its `type` field reads `workspace_member`.